Why should a study tool care how each class will be examined? Marcus, a 1L with four courses, asked himself that when the setup of the claude-for-legal law-student plugin wanted the exam format for every one of them.

His answers in Part 1 of `/law-student:cold-start-interview`, the plugin's setup interview, are reused by other skills. They feed `/law-student:study-plan` and `/law-student:outline-builder`, and each class he lists becomes a scheduled block of study time. The exam formats do a different job: they drive what `/law-student:exam-forecast` and `/law-student:irac-practice` prepare him for. The first of those forecasts exams from professors' past exams, and the second grades IRAC essays.

So Marcus gives the name of each class, its exam format and his place in the syllabus, and the schedule and practice work are built from what he reported.